The cloud account admin needed for linking in Anthropic's Verification Portal differs by provider:

- **AWS:** an AWS account admin
- **Google Cloud:** a project owner
- **Microsoft Azure:** a directory admin and subscription owner

This admin runs the short setup in the cloud that gives Anthropic verification access, so arrange for their help before you begin the link.